`SystemMessageParam` in the Claude C# SDK is used in three steps to add an instruction mid-conversation. First append the next user message, then append the system message, and finally call `client.Messages.Create` with the updated list. In this example `messages` is the conversation's `List<MessageParam>`, and the earlier request already used "You are a code reviewer." as `System`, so the new request repeats that string.

```csharp
messages.Add(new UserMessageParam { Content = "Now review the calling code." });
messages.Add(new SystemMessageParam { Content = "From now on, include type annotations." });

var second = await client.Messages.Create(new MessageCreateParams
{
    Model = "claude-opus-5-6", MaxTokens = 1024, System = "You are a code reviewer.", Messages = messages,
});
```